**Q: Which env vars does Claude for Manufacturing read for commercial rates? Exact names, please.**

There are five, each mapped to one commercial value in the plugin's `shared/secret-config.md`:

| Value | Variable |
|---|---|
| Labor rate | `MFG_LABOR_RATE` |
| Burden / overhead rate | `MFG_BURDEN_RATE` |
| Margin rules | `MFG_MARGIN_RULES` |
| Downtime cost per hour | `MFG_DOWNTIME_COST_PER_HOUR` |
| Scrap costing basis | `MFG_SCRAP_COSTING_BASIS` |

Each value also has a matching plant profile field: Labor rate, Burden rate, Margin rules, Downtime cost per hour and Scrap costing basis. The environment variable is one of two routes for storing a rate, the other being the plant's rates file, and the variable wins whenever it is set.